A developer at a hotel-booking service wants to trust one build server, an office subnet and an IPv6 block, and wonders whether every address must be typed separately. The organization's IP allowlist, a beta feature for Claude Platform and Claude Enterprise organizations, accepts whole ranges.

Each entry is either a single IPv4 or IPv6 address or a CIDR range, the notation in which a suffix such as `/24` sets the size of the block:

```
203.0.113.5
203.0.113.0/24
2001:db8::/32
```

Ranges have a maximum breadth. An IPv4 range can be no broader than `/8`, and an IPv6 range no broader than `/32`, so `2001:db8::/32` sits exactly at the IPv6 limit. The booking service needs three entries: one address for the build server and one range each for the subnet and the block.